**My parser expects `stdout` in every Claude code execution result and crashes on file operations. Aren't the results all the same shape?**

They differ. The `stdout` field belongs to Bash results. In a `text_editor_code_execution_tool_result` block, the inner `content` type depends on the file command Claude issued:

| Command | Inner `type` | Fields |
| --- | --- | --- |
| `view` | `text_editor_code_execution_view_result` | `file_type`, `content`, `num_lines`, `start_line`, `total_lines` |
| `create` | `text_editor_code_execution_create_result` | `is_file_update` |
| `str_replace` | `text_editor_code_execution_str_replace_result` | `old_start`, `old_lines`, `new_start`, `new_lines`, `lines` |

Branch on the inner `type` before reading fields. The `is_file_update` value tells you whether the file already existed. For edits, `lines` is in diff format, for example:

```json
"lines": ["-  \"debug\": true", "+  \"debug\": false"]
```